**The bill and the capped amount don't match**

Finance staff comparing an invoice with an app's monthly limit may find two different numbers. A negotiated discount lowers the bill, but the limit is tallied before discounts, adding up token costs and web search fees at list prices. A discounted customer who allows $200 USD a month can thus see requests refused while owing less than $200 USD. That is how the spend cap works in Claude Platform's Linked billing beta, where a customer's Claude organization pays for an app's usage.